**What gets checked when a Claude tab session runs in Manual mode**

When Claude runs a shell command or starts a sub-agent in a Claude tab session set to **Manual** mode, that action is subject to a safety check on an LLM gateway deployment of Claude Desktop 19.28495.1 or later. The session asks the model provider behind the gateway to do the checking. Shell commands and the sub-agents Claude starts are what this Manual mode provider review covers, and **Server-side Auto mode checks** is the setting that turns it off.